To tell a Model Context Protocol (MCP) server which tool to run, a client on version 2026-07-28 must supply the tool's name as the string `name`, together with request metadata in `_meta` (type `RequestMetaObject`). The tool's inputs go in `arguments`, a string-keyed object with values of any type, and the schema allows it to be omitted. The same holds for `inputResponses` (type `InputResponses`) and the string `requestState`. These five fields make up the parameters of a `tools/call` request, a type named `CallToolRequestParams`.